**How can I work out which research steps to give Claude?**

An exercise in Claude Academy's AI Fluency for Scientists (beta) has you open a new chat on claude.ai and send this prompt:

```
My field is [your field]. I am thinking about using AI for four types of work: coming up with ideas, gathering data, analyzing data, and writing.

For each one, pick a real task from my field. Here in this chat, make me a simple but granular diagram of the workflow. Suggest who does each step: me, or the AI, and label the step with what is getting done.
```

Then look at who does what. Find one step Claude gave to AI that you would keep, and one it gave to you that you would happily hand over. There is no right answer.